A designer has a promising layout sitting in a mockup and no way to click through it unless an engineer finds time. Block's designers faced the same wall. Bradley Axen, Block's Principal Data and Machine Learning Engineer, said in Anthropic's case study: "The barrier to entry for a designer to turn their idea into a working prototype was too high, so they often wouldn't. Now that barrier is almost entirely gone." The change came with codename goose, Block's AI agent running on Claude in Databricks. Axen described the request a designer makes: "Here's a web page in Figma. Let's make a functioning version," and it does it. The case study says this changed Block's design workflow, because designers can build and test functional prototypes before sharing them.